`git.max_push_bytes` and `git.max_session_transfer_bytes` are the byte limits for Git on a self-hosted Claude Managed Agents server. The first (`CMA_GIT__MAX_PUSH_BYTES`) applies to a single push and defaults to `2147483648`, which is 2 GiB. The second (`CMA_GIT__MAX_SESSION_TRANSFER_BYTES`) applies to one session's uploads and downloads added together on one server, and defaults to `8589934592`, which is 8 GiB. Each has a minimum of `1048576`. The session limit alone also takes `0`, meaning no limit.